Use of the Claude Code Analytics API costs nothing for Claude Console organizations on the Claude API. The condition is that the organization has access to the Admin API, of which this analytics API is a part. Requests authenticate with a Console Admin API key, which an organization admin creates on the Admin keys page of the Claude Console at https://platform.claude.com/keys/admin-keys.